"I have a signed token from GitHub Actions. Do I attach it to my Claude calls?" asks the maintainer of a workflow that translates a board game's rulebook.

With Workload Identity Federation, that JWT is traded for a different credential first. The Anthropic SDK posts it to `POST /v1/oauth/token` using the `jwt-bearer` grant defined in RFC 7523. Anthropic then runs two checks. It verifies the JWT against the issuer's JWKS, the public keys of the identity provider. It also tests the JWT against the match conditions of the federation rule, the Claude Console resource that binds an issuer to a service account.

When the JWT passes, the response is a short-lived access token of the form `sk-ant-oat01-...`. That token acts on behalf of the rule's target service account, and it is what the SDK sends on Claude API requests.